Amjad Masad, a Founder and CEO, gave a testimonial that appears on Anthropic's Claude on Google Cloud page. He said: "Our AI agent is made more powerful through Anthropic's Claude models running on Vertex AI." He explained that the integration lets his company easily connect with other Google Cloud services, like Cloud Run, which work together behind the scenes to help customers turn their ideas into apps.